**One check of tool names is not enough**

Per-tool settings that worked last month may no longer apply if someone has since changed what sits behind the gateway. Claude Managed Agents, in beta on Amazon Bedrock, applies an MCP tool's entry only when its name equals the tool's name exactly, and names take the form `<target>___<tool>`. A mismatch raises no error. So after any change to targets or tools, verify every name in the toolset's `configs` (`Configs` in C# and Go) against the AgentCore Gateway's tool list.